In accounts payable at an architecture practice, Kofi matches each software bill against a spreadsheet of expected charges. His rows for Claude are labelled "Standard" and "Premium", and on the latest bill he cannot find either name, so he flags it as a possible error.

The explanation is the Claude Enterprise seat type migration, in which Anthropic replaces Standard and Premium seats with one Claude Enterprise seat whose usage is billed at API sticker price. Once an organization has been migrated, its billing line items carry the new seat type name, "Claude Enterprise", in place of the two old names. Kofi should rename his spreadsheet rows to match. To check that the quantity is right, he can ask an admin to open Organization settings → Billing and confirm that the number of Claude Enterprise seats matches what the practice expects.